An operations analyst sees signs that the same webhook event was processed twice and fears that one agent session may have been run by two containers.

In the Cloudflare Containers demo from anthropics/claude-quickstarts, that outcome is prevented elsewhere. The Cloudflare Worker does deduplicate deliveries on the event ID, tracking "handled" and "in flight" separately. It keeps that record in the memory of its isolate, the instance that served the request. This is only best effort, because Cloudflare may serve a retry from another isolate.

Nothing depends on the deduplication. Claiming a work item is atomic on the server, so a duplicate delivery cannot claim the same item a second time. A session's container is get-or-create, so a repeated start finds the existing container instead of making another.